**Ownership goes to the worker's account, not necessarily yours**

Say you log in to a Mac as `dana` while the Claude Managed Agents self-hosted worker (beta) runs as `agentworker`. The directory that will hold memory stores must belong to `agentworker`. Running the standard command unchanged would give it to `dana`, because the variable in it expands to your own username. Replace `"$USER"` with `agentworker` before running this, with administrator rights:

```bash
sudo mkdir -p /System/Volumes/Data/mnt/memory && sudo chown "$USER" /System/Volumes/Data/mnt/memory
```